Scheduling a delayed wake-up in Claude Code takes three values together: the number `delaySeconds`, the string `reason` and the string `prompt`. A call may omit these three only if it sets the Boolean `stop` to `true`, a field that needs Claude Code v2.1.202 or later. A second Boolean, `noop`, completes the set.

```typescript
const schedule = { delaySeconds: 600, reason: "Tests still running", prompt: "Check the test results" };
const cancel = { stop: true };
```

Both objects fit `ScheduleWakeupInput`, the TypeScript Agent SDK's input type for the `ScheduleWakeup` tool.